After an incident, a product team should shift toward reliability and away from features, and during rapid growth it should put more into scalability and performance. Product age matters too: mature products warrant more tech debt and reliability investment, whereas new ones lean toward feature work with less spent on tech debt. These are the context adjustments to the 70/20/10 capacity split (planned features, technical health, unplanned work) recommended by the roadmap-update skill in the Product Management plugin of anthropics/knowledge-work-plugins.